`ANTHROPIC_AUTH_TOKEN` is set inside each container of the MongoDB cookbook's self-hosted sandbox for Claude Managed Agents, and its value is the environment key, which is also supplied as `ANTHROPIC_ENVIRONMENT_KEY`. The duplication exists because the `ant` CLI's skill-download client resolves only `ANTHROPIC_API_KEY` or `ANTHROPIC_AUTH_TOKEN` and does not look at `ANTHROPIC_ENVIRONMENT_KEY`. Without the second variable, skills silently fail to download.